**What can Claude Opus 5.6 do that's actually new?**

*Most of the upgrade notes I've read are about things that break. I build teaching software for engineering students. Is there an upside for me?*

Two new capabilities of Claude Opus 5.6 fit that use. First, it can build 3D scenes, simulations, and animated explainers, and it does so by writing code, so what you receive is a program to run or embed in your lessons. Second, it can reason about how physical parts fit and work together. For an engineering course, you might ask Claude Opus 5.6 to explain how the parts of a mechanism interact, then ask it to write the code for an animated explainer of that same mechanism.